Few-shot prompting means including a few worked examples in the prompt. In a Claude ticket classification prompt, each example pairs a sample request with its expected `<summary>` and `<intent>` output. The examples show how the response should be formatted, and they improve accuracy and consistency. For a customer's thank-you note, the expected output could read:

```text
<summary>User leaves a positive review of their experience.</summary>
<intent>Support, Feedback, Complaint</intent>
```